One question decides whether a developer is ready for the Claude Academy course "Tool use with the Messages API": have they written the tool loop by hand at least once? That means code that receives Claude's call to a tool, runs the tool, and returns the result to Claude. A yes means the course fits, since it assumes working tool use. A no means the developer should start with Claude Platform 101 and come back afterwards.